**Where does Claude Code put the scratchpad on disk, and can I move it?**

*macOS at home, Linux and Windows at work. Paths, please.*

The scratchpad, Claude Code's per-session directory for Claude's temporary files, is created inside Claude Code's temp directory. That temp directory depends on the platform:

- macOS: `/private/tmp/claude-<uid>/`
- Linux: `/tmp/claude-<uid>/`, or `$TMPDIR/claude-<uid>/` if `$TMPDIR` is set
- Windows: `%TEMP%\claude\`

To relocate it, set the `CLAUDE_CODE_TMPDIR` environment variable, which moves the temp directory that holds the scratchpad. These paths are the parent location, not the scratchpad itself; for a particular session's exact scratchpad path, ask Claude.